Freelance WordPress developer Samir clicked through Claude Code's first login too quickly and ended up signed in with an old account. He is thinking about uninstalling and reinstalling just to get the sign-in screen back.

The `/logout` command is the way to log out and re-authenticate. He types it at the Claude Code prompt:

```text
/logout
```

Logging out has a second effect that Samir should expect. It resets the first-launch setup state, so the next time he runs `claude`, Claude Code walks him through login and through setup again. During that login he picks the correct account, waits for `Login successful` in the terminal, and presses `Enter` to continue.